# `acceptEdits` mode in Claude Code

`acceptEdits` is a Claude Code permission mode, one of the settings that determine when Claude asks for approval. In this mode, file edits go through without a prompt. Claude still asks before running shell commands, making network calls, or touching anything outside your working directory. Shift+Tab cycles through the permission modes. For tighter control than `acceptEdits` gives, stay in default mode.